# Code review: labeling Claude API failures by status alone

This Python helper feeds a dashboard. It receives the HTTP status of a Claude API response and returns a label.

```python
def label(status):
    if status == 200:
        return "ok"
    if status == 400:
        return "invalid request"
    if status == 401:
        return "bad key"
    if status == 504:
        return "timeout"
    return "other"
```

**Comment 1, on `400`.** A 400 `invalid_request_error` covers an issue with a request's format or content, but the API might also attach that type to other 4XX statuses that lack a listed type of their own. Those land in "other" here.

**Comment 2, on `401`.** "Bad key" is wrong when the message begins `CORS requests are not allowed for this Organization`. That response means a browser added an `Origin` header and an organization or workspace setting forbids direct browser requests. Editing the browser request won't help, and the call has to come from our back end.

**Comment 3, on `504`.** It is the listed status for a request that times out while processing, yet `timeout_error` also appears under other codes, such as a 500 when the server's time limit passes before the response starts. We need the full count to find long Messages API requests that should use streaming.

**Comment 4, on `200`.** A stream over server-sent events (SSE) can fail after the 200, through an error event that this helper never sees. The SDK doesn't retry it, so the stream reader must catch and report it.

Suggested change for non-200 responses, using the parsed JSON body:

```python
def label(status, body):
    error = body["error"]
    if status == 401 and error["message"].startswith(
        "CORS requests are not allowed for this Organization"
    ):
        return "browser call blocked"
    return f"{status} {error['type']}"
```